**Code review: pull request "Embed the reports site in our MCP App"**

The change adds an `<iframe>` with the team's reports site to the view of an MCP App in Claude. A view is one rendered instance of the app's UI. The reviewer left three comments.

**Comment 1, on the reports site's server configuration.** The site sends this header and no `frame-ancestors` directive:

```
X-Frame-Options: DENY
```

With that setup the view will open without the site, and the console error will name `X-Frame-Options`. Add a `frame-ancestors` directive containing both `https://claude.ai` and the connector's sandbox host, which is the host under `claudemcpcontent.com` that serves the connector's views. Browsers follow `frame-ancestors` when both headers arrive, so the directive resolves the error. It is also one of the server-side measures that protect a signed-in user's data, because it restricts which pages can frame the site.

**Comment 2, on the view's metadata.** The pull request declares the reports site's origin in `frameDomains`, which is the right place for an embedded site. The view also makes requests and loads assets of its own. Those belong in the remaining `_meta.ui.csp` fields, so please declare them there.

**Comment 3, on layout.** The description says that the report tables look cramped in the conversation and proposes calling `Element.requestFullscreen()`. Plan for that call to fail, in the view as well as in the embedded site. To give the embedded site more space than the conversation offers, show the MCP App in Claude's side panel or full screen.